A backend developer has read all nine chapters of Anthropic's older prompting course. He is now curious whether it goes past single prompts into more involved methods.

It does, in the appendix. Anthropic's Prompt Engineering Interactive Tutorial ends with a part titled "Beyond Standard Prompting," which the README describes as an appendix of even more advanced methods. It covers three topics, listed in this order: Chaining Prompts, Tool Use, and Search & Retrieval. In the table of contents it appears under the Advanced heading, directly after Chapter 9, Building Complex Prompts (Industry Use Cases).

Having finished the chapters in order, he can go on to those three topics next. The repository, `anthropics/prompt-eng-interactive-tutorial`, is no longer maintained, though, since it was written for retired models. Its README points readers to "Prompting best practices" and Claude Academy at academy.claude.com.